**Scripts that must never phone out from a ski resort's network**

A ski resort's maintenance tool has Claude Sonnet 5 write scripts that loop over lift inspection functions. Security is critical here, the engineers want the scripts on their own hardware with the network closed off, and they have concluded that Anthropic's managed solution doesn't meet their requirements.

Programmatic tool calling, in which Claude calls tools from code it writes, is a pattern that can be implemented outside Anthropic's managed service. The variant for this case is self-managed sandboxed execution. The engineers give Claude a code execution tool and describe the functions available in that environment. When Claude calls the tool with code, the code runs on the resort's infrastructure in a sandboxed container with security restrictions, for example no network egress. The approach is complex to build and maintain, and tools that need external resources require a protocol for running calls outside the sandbox.